Re-running failures at a higher `output_config.effort` level, after a first pass of every task at a low level, is a Claude API savings technique and should be adopted as one. The slight pass-rate lift seen in Anthropic's coding runs is not the reason to use it. An honest price for the pattern has two extra items: the cost of the checker that detects failures, and the doubled wall-clock time on each task that fails its first attempt. It applies to models that expose an effort parameter.